**How the `cma-server` chart rotates the environment key**

The `cma-server` Helm chart of self-hosted Claude Managed Agents applies a condition each time its `helm upgrade` command runs. If the current environment key expires within 60 days, the upgrade stores a new key in the Kubernetes Secret `cma-environment`.

```bash
helm upgrade cma-server kubernetes/server/chart --namespace cma-server -f cma-server-values.yaml --wait
```

Nothing else renews the chart-created key. An install whose server chart isn't upgraded during those 60 days therefore receives no new key before the old one expires.